# Troubleshooting: a destructive shell command ran in auto mode

**Applies to:** Claude Code CLI and the desktop app, in auto mode, where a classifier screens tool calls in place of routine permission prompts.

**Symptom.** Claude ran a Bash or PowerShell command with a destructive argument, and the classifier did not block it.

**Likely cause.** One of your allow rules matched first. Auto mode discards sweeping rules like `Bash(*)`, but it leaves narrow ones like `Bash(npm test)` active by default. Claude Code evaluates those narrow rules before the classifier runs, unless the command carries per-command allowed domains. When a rule's prefix matches, the rest of the command can include a flag or script path that you never had in mind, and the classifier gets no chance to judge it.

**Fix.** Suspend the shell allow rules by adding this to `~/.claude/settings.json`:

```json
{
  "autoMode": {
    "classifyAllShell": true
  }
}
```

With the value `true`, Bash and PowerShell allow rules stop applying for as long as auto mode is active. They are also suspended in plan mode while the classifier reviews commands.

**If you use the desktop app.** Its `/permissions` dialog offers no **Auto mode** tab. For a local, WSL, or SSH session, make the change in the `autoMode` block of `~/.claude/settings.json` on the machine or WSL distribution that hosts the session. For an SSH session, that means the remote machine's file.

**Side effect to expect.** Commands that previously passed on an allow rule alone become slower in auto mode and plan mode, since every one of them now waits for the classifier's verdict.